A novelist notices that revising with an AI system leaves her more tired than revising with her longtime editor, and she can't say why.

"Now find your own loops," an exercise in Claude Academy's AI Fluency for Creative Work course, gives her four questions. First, where does she run the inner loop (describing what she wants, evaluating what comes back, refining), and where does it break down? Second, where does the outer loop operate: the decisions about what gets handed over and what stays hers, and her responsibilities when the work goes into the world? Third, how do the two loops interact in her practice? The fourth applies only when comparing a human collaboration with an AI one, as she is: what did the human collaborator do that she had to do herself?